**Which update control applies at which start**

A help desk lead is auditing Claude Desktop on Macs and Windows PCs connected to Claude for Government. He sees two controls against self-updating and wants to know which one a device obeys.

With `disableAutoUpdates` set to `true` in the device's configuration profile, it depends on how the app starts. When it starts with a user signed in and can reach Claude for Government, it follows the **Block automatic updates** setting on the Config page. At other starts, such as after a user signs out, it follows the profile key. An agency that distributes updates itself therefore sets both.

Versions earlier than 1.25927.0 behave differently. The Config page setting alone does not reliably stop updates there. The app follows the profile key at every start, so updates stay off for signed-in users too until the key is removed.